**Shaping AI disclosure norms before a policy arrives**

Norms for disclosing AI use are often shaped by the people who begin disclosing first. An employee whose organization hasn't yet written a policy need not wait for one. Starting right away sets a personal standard of transparency, and showing the approach to a manager or team lets it inform the policy that eventually comes. The practice to start is the AI diligence statement, a description of what an AI tool such as Claude did, what you did, and how you verified the outcome.